The `review-pr` command in the pr-review-toolkit plugin picks its review agents according to what changed in the code:

- code-reviewer is always applicable and covers general quality.
- pr-test-analyzer applies if test files changed.
- comment-analyzer applies if comments or docs were added.
- silent-failure-hunter applies if error handling changed.
- type-design-analyzer applies if types were added or modified.
- code-simplifier runs after the review has passed, to polish and refine.